Some pre-closing actions become visible only when findings are aggregated. A §280G cleansing vote spanning several employment agreements, or a composite consent package, can slip past a mechanical, memo-by-memo reading of diligence extractions. To catch such items, the most recent exec-tier brief in the deal folder, written by the `deal-team-summary` skill, is compared with the closing checklist, and whatever it flags for pre-closing action that the list lacks gets added. That reconciliation is part of Mode 2 of the closing-checklist skill in the corporate-legal plugin of Anthropic's claude-for-legal repository.